**Go's autocomplete shows me three type names that all start with `MessageBatchNewParams`. Which goes where when I build a Claude batch?**

Read them from shortest to longest, since each longer name sits one level deeper. In the Go SDK's Message Batches API, `anthropic.MessageBatchNewParams` is the outer value, and its `Requests` field is a slice of `anthropic.MessageBatchNewParamsRequest`. Every element of that slice has a `CustomID` string, which is your label for the request, and `Params`, an `anthropic.MessageBatchNewParamsRequestParams` holding the request body.

```go
params := anthropic.MessageBatchNewParams{
    Requests: []anthropic.MessageBatchNewParamsRequest{
        {
            CustomID: "invoice-42",
            Params: anthropic.MessageBatchNewParamsRequestParams{
                Model:     "claude-opus-5-6",
                MaxTokens: 16000,
                Messages: []anthropic.MessageParam{
                    anthropic.NewUserMessage(anthropic.NewTextBlock("List the line items")),
                },
            },
        },
    },
}
```

Pass `params` to `client.Messages.Batches.New(ctx, params)`.